The owner's name already appears inside the `sub` string of a GitHub Actions identity token, as in `repo:your-org/your-repo:ref:refs/heads/main`, but parsing that string has edge cases. A Workload Identity Federation rule for the Claude API can add defense in depth by checking the owner a second time through a dedicated claim. That claim is `repository_owner`, placed under the rule's `claims`:

```json
"claims": { "repository_owner": "your-org" }
```